**List Plugins and members' personal marketplaces**

List Plugins (`GET /v1/organizations/plugins`) in the Claude API treats Plugins from members' personal plugin marketplaces like the organization's own: both are listed with the same detail. The files of a personal-marketplace Plugin can be downloaded through the version archive endpoint, and those downloads can be recorded on the Compliance API activity feed. List Plugins is part of the Plugins API, offered to Claude Enterprise organizations only and not to Claude Platform (Claude Console) organizations or organizations with HIPAA readiness enabled.